Luis is designing a fact-checking service for a local newspaper. He assumed he would need a back-and-forth loop: call the API, wait while Claude looks something up, call again for the next lookup, and repeat until the article is checked.

With the web search tool in the Messages API, the normal flow is simpler. Claude usually does all its searching during one request. Luis's code sends that request and gets back the finished answer.

The word "usually" matters for his design. The API can pause a long-running turn, and when it does the response has a `stop_reason` of `pause_turn`. His code should therefore look at `stop_reason` before treating a response as final. On a pause, it sends the response's content back as an assistant message, with the same tools, and Claude continues.